**Q: How does the claude-for-legal bar prep skill choose what to ask me, and how can I tell whose rules a question is using?**

The `bar-prep-questions` skill in Anthropic's law-student plugin tells Claude to scope its questions to the subjects tested on the student's exam and to weight them toward the student's weak subjects. In a mixed session, which combines Uniform Bar Exam (UBE) or majority rules with state-specific rules, Claude is told to label each question by its rule body. The labels look like this:

```
[UBE/majority]
[CA-specific]
[NY-specific]
```

A question tagged `[CA-specific]`, for example, uses California's rule.